**Textbook passage: three groups of Claude models and how each is told to think**

Extended thinking lets a Claude model reason before it answers. The Claude API controls it through the `thinking` field of a request, and the right value depends on which group the model belongs to.

The oldest group takes a token budget. A request enables thinking with `thinking: {type: "enabled", budget_tokens: N}`, where N is 1024 or more and smaller than `max_tokens`.

Fable / Mythos 5/5.1/5.2, Opus 4.6+ and Sonnet 4.6+ form the second group, which uses adaptive thinking, written `thinking: { type: "adaptive" }`. The budget was phased out across this group in two steps. Opus 4.6 and Sonnet 4.6 treat `budget_tokens` as deprecated. Fable / Mythos 5/5.1/5.2, Opus 4.7+ and Sonnet 5+ have it removed and reply with a 400 when it is sent. Claude Haiku 5.5 offers adaptive thinking only and also rejects `budget_tokens` with a 400.

A third group sits inside the second. On Claude Opus 5.6, Claude Sonnet 5.6 and Claude Opus 5.5, thinking is always on. Neither a thinking budget nor `{ type: "disabled" }` is allowed there, and each produces a 400. The remaining control over depth is `output_config.effort`.

An absent `thinking` field is read differently across models:

| Model | Request with no `thinking` field |
|---|---|
| Claude Opus 5.6, Claude Sonnet 5.6, Claude Opus 5.5 | thinks (always on) |
| Claude Opus 5, Claude Haiku 5.5 | thinks (adaptive, on by default) |
| Opus 4.8, Opus 4.7 | does not think |

For the three always-on models and for Claude Opus 5, sending `{ type: "adaptive" }` is equivalent to leaving the field out.